Dev, a systems administrator at a logistics company, keeps a diagram of where each internal tool's output lives. An engineer shows him a chart of deploy failures that Claude Code turned into a web page, and Dev wonders whether the page is sitting on the engineer's laptop or on one of the company's servers, and whether he has to provide hosting for it.

The page is a Claude Code artifact, a live, interactive page published from a session to a private URL on claude.ai. Artifact content is stored on Anthropic-operated infrastructure, so Dev records Anthropic as the place where the content is kept. One case differs: when a requirement for artifacts isn't met, Claude writes a local HTML file or says it cannot publish. For an internal tool that needs a backend, Dev deploys it on his own infrastructure instead of publishing an artifact.